**Troubleshooting: Entra ID errors during Claude Desktop bootstrap sign-in**

These entries apply when Claude Desktop signs users in through Entra ID before fetching configuration from an organization's bootstrap server, the HTTPS endpoint that returns per-user settings. The identity provider is described in the `bootstrapOidc` key, and its `scopes` attribute lists the requested scopes. `CLIENT_ID` stands for the app registration's client ID.

**The sign-in page shows `AADSTS900144`.** The probable cause is an empty `bootstrapOidc.scopes`. The value is required, so fill it in. An `invalid_request: scope` error from an identity provider has the same likely cause.

**Entra answers `AADSTS500011`, "resource principal not found".** This usually means the app registration lacks an Application ID URI. Open **Expose an API** on the registration and set one.

**Silent refresh fails roughly one hour later with `AADSTS90009`.** Look at the form of the scope. The likely culprit is this value:

```
api://CLIENT_ID/.default
```

Replace it with the bare-GUID form:

```
CLIENT_ID/.default
```

**The bootstrap server logs `unexpected "iss"` or `unexpected "aud"` although the Entra token is valid.** These messages refer to the token's issuer and audience claims. The registration's accepted-token-version is probably still at its default. Either of two fixes works:

- Change accepted-token-version to `2` in the registration's Manifest.
- Change the server so that it accepts the v1 forms (`sts.windows.net` and `api://CLIENT_ID`) alongside the v2 forms.